"Generate environment key" is the Console action, found on the environment's page, that produces `ANTHROPIC_ENVIRONMENT_KEY` for a self-hosted environment in Claude Managed Agents. The resulting value looks like `sk-ant-oat01-...`. Its scope is the work queue of that one environment, meaning the queue that your worker long-polls for sessions to serve. Two platforms are exceptions: keys generated in the Console do not work against the Claude Platform on AWS endpoint, nor on Claude Models on Google Cloud (Anthropic managed).